**Authorization, token, registration and metadata endpoints: who calls each**

The authorization endpoint in a Claude Enterprise OAuth sign-in to an MCP server behind an MCP tunnel is called by the member's browser. It has to be public or sit on a corporate network that the member's device is on. The metadata, the token endpoint and any dynamic client registration endpoint are called by Claude, and each must be public or on a tunnel hostname. Tunnel hostnames accept connections from Claude alone, which means no browser can load one.